The eval runner contract in the claude-api skill is a set of output files and directories, so it does not depend on JavaScript. It consists of `results.jsonl` rows, transcripts at `traces/<id>_rep<k>.json`, an `errors.jsonl` file, and variant directories named `baseline` or `v<N>`. Fields are defined in the skill's `shared/evals/report/SCHEMA.md`. If neither `node` nor `bun` is installed, the runner for a Claude app eval is written in the project's own language against this contract, and nobody is asked to install a runtime.